**Does order matter in the `edits` array? I want tool clearing first, thinking second.**

It matters, and that order is backwards. Context editing, a beta Claude API feature enabled with the `context-management-2025-06-27` header, removes selected content from conversation history before the prompt reaches Claude. One request can use both of its server-side strategies: thinking block clearing (`clear_thinking_20251015`) and tool result clearing (`clear_tool_uses_20250919`). Whenever you use multiple strategies, `clear_thinking_20251015` must be the first item in `context_management.edits`. In Python:

```python
context_management={
    "edits": [
        {"type": "clear_thinking_20251015"},
        {"type": "clear_tool_uses_20250919"},
    ]
}
```

Each entry is configured independently, so you can give the two strategies their own `keep` values without one affecting how you write the other.